Some authenticated calls in Claude Managed Agents (beta) can't rely on a vault, the Anthropic-managed credential store. The secret can then stay with your orchestrator, out of the sandbox's view, and you need not open any public endpoint. The exchange uses the authenticated event stream in both directions: an allowed `agent.custom_tool_use` event arrives from the agent, your code makes the call with its own credential, and `user.custom_tool_result` carries the answer back. To set this up, register a custom tool.